**Letting the sandbox proxy read HTTPS requests**

By default, the proxy that Claude Code's sandbox uses leaves TLS alone: it does not terminate the connection or inspect it. To read what is inside an HTTPS request, the proxy has to terminate TLS, and `mask` credential substitution depends on that ability. Content filtering is not part of what termination provides. The Claude Code setting that enables it is `sandbox.network.tlsTerminate`, which is experimental and can be turned on with `{"sandbox": {"network": {"tlsTerminate": {}}}}`.